**Q: I read that the math-olympiad plugin checks whether a proof "proves too much". How would a verifier actually do that?**

That is Pattern 4, "Would it prove a famous open problem?", in the verifier_patterns.md file of the math-olympiad plugin in Anthropic's claude-plugins-official repository. The verifier specializes the claimed theorem to the most famous object in its class, such as ζ(s), the Ramsey number or the Collatz map, and asks whether the specialization would settle a known open problem.

To run it, find the step where the argument uses a generic property. Then ask whether ζ, or whatever the canonical hard instance is, actually has that property. The file states that "the gap is always where it doesn't."